**`gen_ai.agent.id`, `gen_ai.memory.store.id`, and `gen_ai.memory.record.id`**

These three string attributes appear on the OpenTelemetry spans that the Anthropic SDK emits for requests, and each is tied to one group of SDK methods. `gen_ai.agent.id` holds the agent ID on the agent methods. `gen_ai.memory.store.id` holds the memory store ID on the memory store methods. `gen_ai.memory.record.id` holds the memory ID on the memory methods.